A release manager named Greg wants the tooling on his Linux test servers to stay put during a long testing cycle. He has considered writing a script that watches those servers for any change to the software that Claude placed on them.

A setting gives him that control. His organization deploys Claude Desktop on third-party (3P) with the offline installer, and testers use SSH remote sessions, for which the app puts two programs on a host: the remote server and the Claude Code engine. The Claude Desktop version determines the version of both. With `disableAutoUpdates` set to `true`, the two programs change on his hosts only when the administrator distributes a new installer.

Greg asks the administrator to set `disableAutoUpdates` and to hold the next offline installer until the cycle ends. The bundled programs are for Linux hosts only, which matches his test servers.